A YUV420 (I420) frame is stored as three planes. The Y plane carries brightness and holds width × height bytes. The U and V planes carry color, and each is half the width and half the height of the frame, which makes each one quarter the size of Y. The Zoom plugin's Send Raw Video example for the Zoom Video SDK on Windows allocates three separate buffers to match.

```cpp
size_t ySize = m_width * m_height;
size_t uvSize = ySize / 4;

char* yBuffer = new char[ySize];
char* uBuffer = new char[uvSize];
char* vBuffer = new char[uvSize];
```